**Brackets as a pattern in `sandbox.filesystem` entries**

The brackets in a Claude Code `sandbox.filesystem` entry like `./app/[slug]` name a real directory, and in some lists they are also a pattern. This happens in every list on macOS, and in `denyRead` and `allowRead` on Linux and WSL2. The entry then additionally matches any path under `app` whose name is one character from `slug`, such as `app/s` or `app/g`. When the entry is in `allowRead`, or in `allowWrite` on macOS, sandboxed commands can reach those paths as well, so rename any that they shouldn't reach.